**Why a channel member sees Claude Tag connectors but no way to add one**

An ordinary member of a Slack channel can view which connectors (Claude's own credentials for tools) the channel has, yet finds no option for adding another. Claude Tag shows that option only to people allowed to manage Claude's setup, either for the whole organization or for that specific channel. Channel managers are in the second group for their assigned channels. For those people, a connector can be added directly from the channel's Configure page.